**Q: Does turning off telemetry in Claude Code kill the sync of my claude.ai plugins?**

It depends on which variable you set. In a Claude Code terminal session, plugins from your claude.ai account don't sync or load when the session doesn't fetch feature flags from Anthropic. Setting `CLAUDE_CODE_DISABLE_NONESSENTIAL_TRAFFIC` is one way to end up in such a session.

The narrower variables behave differently. With only `DISABLE_TELEMETRY` or `DO_NOT_TRACK` set, plugins can still sync on Claude Code v2.1.341 or later. One exception applies: if you also point `ANTHROPIC_BASE_URL` at a host other than Anthropic's, plugins don't sync. So when plugins are missing after `/login`, check those variables and your Claude Code version.